**MCP servers dialog and usage reset times in Claude Code for VS Code**

The MCP servers dialog in Claude Code's VS Code extension changed its order of actions in release 2.1.334: for a server that failed to connect, it offers Reconnect before Authenticate. The same release changed how usage reset times are shown. They follow VS Code's display language, provided the time format setting is left at its default.